**Canary, one of three cheap gates**

A canary is a single case run ahead of an unattended or expensive eval pass in the `/claude-api hillclimb` loop for a Claude-powered app. Its error and latency profile is compared with the baseline's, and a degraded profile means holding the round. The canary sits beside two other gates: the premise probe, which tests that a config change is accepted, and the printout of the runner's resolved scope. Each costs at most one case, while the full pass costs all of them.